"Get us onto the latest Claude client" is the whole text of a ticket for a wedding-seating planner whose Python code is still on a 0.x release. The developer who picks it up plans one pull request covering everything.

The ticket hides two different migrations of the `anthropic` Python SDK. The first goes from 0.x to 1.x and stays on Claude API version `2023-06-01`. Its work is mostly mechanical: long-deprecated surface is gone, `httpx2` replaces `httpx` as the HTTP layer, and Python 3.10 is the minimum. The second goes to SDK 2.x, which sends `2026-10-21` and is handled as an API version migration, with its own procedure.

The developer should first settle which target the ticket means. For a project stopping at 1.x, the pin names the newest published 1.x release, which `pip index versions anthropic` reveals.